**Q: Can I save a Claude whiteboard to a file and load it back in later as a board?**

You can do the first half only. To save a board from Claude Whiteboards (in beta) as a file, click "Share," go to "Export," and choose PNG. Importing a board from a file isn't possible, so an exported file can't be loaded back as a board.

Pictures and videos can be added to a board, but that puts media on a board and isn't a board import. To keep working later, open the original, since every whiteboard you create is saved in the Artifacts tab.